An agent in a Claude Managed Agents session can get help in three forms under the multiagent orchestration beta. It may assign tasks directly and read the reports that come back, which is delegation to subagents. It may instead write a program that runs many agents in the background and merges what they produce, an approach called dynamic workflows. Or it may keep the work and ask another model for guidance, and that model is the advisor. Only the first two hand work off.